The top-level `servers/` directory of the anthropics/healthcare GitHub repository is reserved for the source of customer-hosted MCP (Model Context Protocol) servers. These are standalone deployables meant for data that never leaves the customer's network, and the directory's README gives clearinghouse 835s and eligibility as its examples. According to that README, the directory is still empty: it states "Nothing here yet."